Retrieving AI Companion conversation archives from Zoom is done with a GET request to a path that contains a `{userId}` placeholder:

```
GET /aic/users/{userId}/conversation_archive
```

The Zoom plugin for Claude, in Anthropic's knowledge-work-plugins repository, lists this as the single endpoint of the Zoom AI Companion API. It is filed under the tag Archive and carries the operation ID `GetAICconversationarchives`.